Someone who wants to know what files AI agents are touching across an endpoint fleet can put the question to Claude in plain English. The same goes for which agents are running, who is using them, and which prompts are being issued. These questions are offered by the Origin plugin, as described in its Claude marketplace listing.